`archived_at` and `created_at` are the two timestamp fields of a `BetaOrganizationTunnel` object, which describes an MCP tunnel and is returned by the Claude Admin API's deprecated beta Archive Tunnel endpoint. Both use RFC 3339 datetime strings. `created_at` states when the tunnel was created, for example `2024-10-30T23:58:27.427722Z`. `archived_at` states when the tunnel was archived, and it is `null` if the tunnel is not archived.